Programmatic access to the models found in claude.ai and Claude Code comes in two forms. A developer can write and run an agent loop on the Messages API, or hand the loop, tools and sandbox to Claude Managed Agents, a prebuilt agent harness on managed infrastructure. Both options belong to Claude Platform, and the choice between them rests mainly on who is to run the loop.